**Q: I clicked Customize on a plugin in Claude Cowork and now I'm staring at an empty task. What do I say?**

Hand Claude real samples of your team's work and name the skill you want changed. For a plugin that contains an `/nda-triage` skill, you could provide a few past NDAs and write:

```
Here are our last three red-lined NDAs. Update the /nda-triage skill in this plugin so the format and tone match these.
```

That prompt supplies examples to use as a base, identifies which skill (one playbook within the plugin) to update, and states what should match. Claude adapts the installed plugin in place. The task itself is opened from Customize → Plugins → [Plugin name] → **Customize**.